**Review comments on a worker launch script**

The pull request adds this script for a self-hosted Claude Managed Agents environment served by the `ant` CLI:

```sh
export ANTHROPIC_ENVIRONMENT_KEY=sk-ant-oat01-...
ant beta:worker poll \
  --environment-id env_... \
  --environment-key "$STAGING_KEY" \
  --max-idle 60s \
  --unrestricted-paths
```

1. **Two keys.** The exported variable has no effect here, because an explicit `--environment-key` overrides `ANTHROPIC_ENVIRONMENT_KEY`. Keep one. The ID could likewise come from `ANTHROPIC_ENVIRONMENT_ID`, since the flags fall back to these variables.

2. **No `--workdir`.** The default is `.`, so tools would operate in, and be sandboxed to, whichever directory the script is launched from. Name the directory.

3. **`--max-idle 60s`.** This repeats the default and can go. If log output needs adjusting later, there is a `--log-format` flag.

4. **`--unrestricted-paths`.** The command does list this flag; please read its entry in `ant beta:worker poll --help` and explain why we need it. It does not carry over if we move to the SDK worker. There the old `unrestricted_paths` option raises when passed, and extra directories go in `allowed_roots`.

5. **Stopping.** The description proposes a wrapper to wait for running work. The poller already drains in-flight work on SIGTERM or SIGINT and then exits cleanly.

Suggested replacement:

```sh
export ANTHROPIC_ENVIRONMENT_KEY=sk-ant-oat01-...
ant beta:worker poll --environment-id env_... --workdir /workspace
```

Approval assumes that the agent needs only the CLI's fixed built-in tools and no memory stores, which this worker does not mount.